Revoking or changing a document's access in a DealCentre data room takes effect at once on what Claude's tools can return, as the relevant Claude marketplace listing describes it. It also states that no second copy or cache of permissions exists for stale data to be served from. These statements concern the Intralinks DealCentre AI MCP server.